A data analyst at a bicycle retailer has been asked to report on how a spring campaign's short web addresses performed. Before relying on Claude for it, he wants to know exactly which operations exist for pulling click numbers.

Four tools in the Linkly connector for Claude deal with clicks and analytics: `get_analytics`, `get_analytics_by`, `get_clicks` and `export_clicks`. Linkly is a link-management and analytics platform, and the connector gives Claude access to the analyst's authenticated Linkly workspace once he signs in via OAuth. The click analytics that it offers include time-series data, breakdowns by country, device and referrer, and raw exports. For his report, three of the four tools retrieve data, as their `get_` prefix indicates, and `export_clicks` is the one named for exporting clicks.